Staff at a professional sports league use Claude in Slack to draft match-day notes, and the communications lead wants its settings there adjusted. The league's developer, who recently automated cost labels for claude.ai projects, looks through that code for a way to make the change, since both features have "tag" in their names.

The shared word is misleading. Claude's settings in Slack are changed with the Claude Tag API, and those settings aren't related to project tags. Project tags are a beta Claude Enterprise feature: labels on claude.ai projects, such as `team` set to `research`, set through the Admin API so that reports can group usage and cost. The developer therefore leaves the cost-labeling code as it is and writes the Slack change against the Claude Tag API.